"Now generally available for paid plans with network and egress controls" is the update that Anthropic dated October 21, 2025 and attached to its post "Claude can now create and edit files". It marked the move from the preview of September 9, 2025 to general availability on paid plans. The feature it describes is file creation, through which Claude makes and edits Excel spreadsheets, PowerPoint decks, documents and PDFs.